An online auction prototype stores lots in PostgreSQL and keeps live bids in Redis. Its developer wrote install commands for both into the agent's task, then removed them on a hunch, and now the tests cannot connect to either one.

The software is there but idle. Cloud sandboxes in Claude Managed Agents (beta), which are Linux containers on Anthropic-managed infrastructure, include PostgreSQL 16 with the `psql` client and Redis 7 with `redis-cli`. Both servers are installed, and neither is running by default. The fix is to tell the agent to start each server before it runs the tests; nothing has to be installed.

For a quick scratch table, SQLite is also available. The sandbox provides it through language bindings, such as Python's `sqlite3` module:

```python
import sqlite3
```

These databases come with `cloud` environments only; self-hosted sandboxes have what your worker provides.